# Decision guide: subagents or the Workflow tool in the TypeScript Agent SDK

The Claude Agent SDK offers two ways to spread a job across several agents. The number of agents that the job needs decides between them.

**A few delegated tasks per turn: use subagents.** Subagents are separate agent instances that Claude invokes through the Agent tool, turn by turn. Running `style-checker`, `security-scanner` and `test-coverage` side by side during a code review is a job of this size.

**Dozens to hundreds of agents: use a dynamic workflow.** The `Workflow` tool moves the orchestration into a script, and the runtime executes that script outside the conversation context. The tool is available in the TypeScript Agent SDK v0.3.149 and later. To auto-approve workflow runs, list `Workflow` in `allowedTools`:

```typescript
import { query } from "@anthropic-ai/claude-agent-sdk";

for await (const message of query({
  prompt: "Audit every service in this repo for unhandled promise rejections",
  options: {
    allowedTools: ["Read", "Grep", "Glob", "Workflow"]
  }
})) {
  if ("result" in message) console.log(message.result);
}
```

**Staying with subagents on Claude Opus 5: bound the run.** Opus 5 is readier to delegate than earlier models, so caps on subagent growth count most on queries that use it. Set `CLAUDE_CODE_MAX_SUBAGENT_SPAWN_DEPTH` for how deeply subagents nest and `CLAUDE_CODE_MAX_CONCURRENT_SUBAGENTS` for how many run at once, both through the `env` option. Set `maxBudgetUsd` (`max_budget_usd` in the Python SDK) for what the whole query may spend. Upgrade to TypeScript SDK v0.3.219 or later, or Python SDK v0.2.127 or later, before depending on these caps, because older releases lack some of them or use different defaults.